**Q: We've got a nightly cleanup script that's in no hurry, and a Priority Tier commitment on Claude Opus 4.8. How do I keep that script off the priority pool? Python SDK.**

Pass `service_tier="standard_only"`. Once an organization has a commitment, Messages API requests use Priority Tier by default, because the parameter's default value, `"auto"`, takes priority capacity when it's available. Opting out is per request and limits that call to standard tier capacity:

```python
client = anthropic.Anthropic()

message = client.messages.create(
    model="claude-opus-4-8",
    max_tokens=1024,
    messages=[{"role": "user", "content": "Tidy up these tags."}],
    service_tier="standard_only",
)
```

Calls that omit the parameter keep using Priority Tier when capacity allows. This choice matters only for existing commitment holders, as service tiers are legacy and commitments are no longer sold.